# What carries over and what does not: a comparison from Claude Code 2.1.268

Four items in the Claude Code 2.1.268 release notes, dated September 10, 2026, dealt with state that persists from one moment to the next. Each drew the boundary in a different place.

**Within one conversation.** On Bedrock, Vertex and Foundry, the tool list was made byte-stable from the start of a conversation to its end. Tools that connected late were loaded deferred so that the list was not rewritten. Those providers also began receiving environment, model and settings details from the system prompt as attachments. Both changes matched first-party sessions.

**Between launches.** Picking up a session with `--continue` or `--resume` showed the conversation right away. SessionStart hooks no longer held up the display, and sending the first message no longer meant re-reading the entire transcript.

**Between reviews.** In Code Review, a finding continued to count as open in later reviews until its thread was resolved. Replying to the thread was not enough. A note under the still-open findings list in follow-up reviews spelled this out.

**Between Slack channels.** Claude Tag, Claude's presence in Slack, narrowed its memory in public channels. Every public channel kept notes of its own, and a note Claude had saved in one was no longer recalled in another. Workspace notes were the exception and remained shared.